**Q: Does Anthropic offer any guide for matching a type of agent failure to a fix?**

Yes, as a set of questions to consider. The September 29, 2025 article "Building agents with the Claude Agent SDK" pairs these symptoms with possible remedies:

- **The agent misunderstands the task.** It might be missing key information, so consider altering the structure of your search APIs to make what it needs easier to find.
- **The agent fails at a task repeatedly.** Consider adding a formal rule in your tool calls to identify and fix the failure.
- **The agent can't fix its errors.** Consider giving it more useful or creative tools so it can approach the problem differently.